**Resuming after a `ValueError` from the Python tool runner**

*My streaming tool runner raised `ValueError` partway through a long Claude API conversation. I assumed I could read the messages back out of the runner and loop over it again. How is that done in the Python SDK?*

Neither step is available. The Python runner from `client.beta.messages.tool_runner(...)` (beta) exposes no `params` read, so the conversation can't be pulled back out that way, and a consumed runner cannot be iterated again.

Recovery means starting a new runner from a mirrored history: your own list of messages, appended to while you iterate. For each turn, record the assistant message from `stream.get_final_message()`. For a turn that continues, also record the result of `runner.generate_tool_call_response()` when it is not `None`. After the `ValueError`, create a fresh runner with that list as its messages.